**Q: Usage of our agentic coding tools is growing and people need help. Hire outside trainers, or lean on our own early adopters?**

Anthropic's article "How to scale agentic coding across your engineering organization" favors your own people. It recommends that the original pilot group transition to an advisory role as more people use the tools, running workshops, creating educational content and serving as resources when others encounter challenges. According to Anthropic, this tends to work better than external training programs. Internal champions understand your specific environment, can give relevant examples from actual projects, speak the organization's language and know its particular pain points. The article calls this step scaling through internal expertise.